**Two requests to make of a customer after a non-streamed refusal**

Without streaming, your app can't tell whether Claude began a reply that was then cut or whether Anthropic couldn't bill the customer's organization from the start, as happens with a suspension. Under Claude Platform OAuth linked billing (beta), both end in the same HTTP `402`, and a refusal before the reply states no reason. Your message to the customer therefore needs two asks: buy credits on their Billing page, and review their Claude account and billing status with Anthropic. The Claude API code that calls for this is `linked_organization_billing_unavailable`.